The office manager of a small architecture practice keeps a spreadsheet of the software the staff use, with a column for who stands behind each item. A colleague has asked to let Claude edit project letters on a Mac, and the manager is about to type "Microsoft" in that column because the letters are Word files.

That entry would be wrong. The tool in question is Word (By Anthropic), an extension in the Claude plugin marketplace, and its listing states: "It is not affiliated with or endorsed by Microsoft Corporation." The extension does operate Microsoft Word, which it controls on macOS through AppleScript automation, but controlling the application does not make it a Microsoft product or give it Microsoft's endorsement. The manager can record it under its full name, Word (By Anthropic), and note that it has no Microsoft affiliation.